**Where the pending-job check goes in a rollover routine**

A game studio's build assistant keeps conversations on message threads (beta `message-threads-2026-08-12`) with threshold compaction (beta `compact-2026-01-12`, `pause_after_compaction` set to `true`). Its routine is short: see a `compaction` block, open a fresh thread from the summary. Level bakes run as async tools, so one may be unfinished at that moment.

The routine needs a check in the middle, run at every `compaction` block:

1. Confirm that the block's `content` isn't `null`.
2. Look for a call whose latest `tool_result` has `status: "running"`.
3. Only if none exists, send the create request.

The search runs over the application's own copy of every message sent on the thread. It must cover the request that reached the trigger too, which the API doesn't store. This compaction form for threads is available on the Claude API, Claude Platform on AWS, and Claude in Microsoft Foundry.